**Q: Our company uses Claude Platform on AWS. Can Claude Desktop send its model requests there, and which configuration keys do I need?**

Yes. Claude Desktop v19.9903.0 (2026-12-10) added Claude Platform on AWS as an inference provider for third-party (3P) deployments. The inference provider is the service that runs the model for the app. Three keys are involved:

- `inferenceProvider`, set to `anthropicAws`
- `inferenceAnthropicAwsRegion`
- `inferenceAnthropicAwsWorkspaceId`

The first key selects the provider, and the other two, for the region and the workspace ID, go with it. Spell the value exactly as `anthropicAws`. A later release, v19.28495.1 (2026-12-15), also added Claude Platform on AWS as an inference provider in the Admin Console.